**Folder access for file output in Cowork**

Cowork, a workspace in Claude, can write its results straight into a folder the user has given it access to. For a bank reconciliation, the user points Cowork to the folder where the final journal entries should be saved, and does so before starting the task. Claude can then write the reconciliation output directly to that location.